**My library isn't on npm, it's split between PyPI and crates.io. I assume the download numbers for Anthropic's Claude for Open Source Program only count npm?**

No, npm is only one of the registries that count. The download threshold for maintainers and library authors is 200,000 or more combined monthly downloads across any registry, and the program names npm, PyPI, crates.io, RubyGems, or similar. Downloads are also just one of three ways into this category, which is meant for people who maintain packages that others build on. The other two are 500 or more dependent repos, or 100 or more dependent packages. Maintainers who meet any one of the three are invited to apply for the program's 6 months of free Claude Max 20x.